Nothing in the call below names an API version, yet the request still runs against one, as all Claude API requests do.

```python
from anthropic import Anthropic

client = Anthropic()
message = client.messages.create(
    max_tokens=1024,
    messages=[{"role": "user", "content": "Hello, Claude"}],
    model="claude-opus-5-6",
)
```

The version that applies is the one that was current when the installed library's major version shipped. In other words, the major version of the Anthropic Python SDK (`anthropic`) supplies the Claude API version for this request.